Salesloft has a listing on the Claude marketplace, found at claude.com/marketplace/plugins/salesloft. The listing carries the tagline "Query live data about deals, engagement, and pipeline". What it offers is access to a user's live Salesloft data directly inside Claude, and the page includes an "Add to Claude" button.